**Self-check: five questions on Managed Agents memory stores**

These questions cover memory stores in Claude Managed Agents, a beta feature whose endpoints use `anthropic-beta: agent-memory-2026-07-22`.

*1. An agent must recall on Friday what it noted in a different session on Monday. Which feature fits?*
A memory store fits. It is persistent memory, scoped to the workspace, and it outlives any one session.

*2. A session was started without its store. Can the store be added now?*
No. Attachment happens only at session creation, through an entry in `resources[]`. A new session has to be created with it:

```json
{"resources": [{"type": "memory_store", "memory_store_id": "<store id>"}]}
```

*3. That store was archived last month. Does the entry above still work?*
It does not. After `POST /v1/memory_stores/{memory_store_id}/archive`, the store can't be attached to new sessions and can't be written to, and the step can't be undone. API reads, deletes and redaction remain available.

*4. Which filters help find stores from a given month, archived ones among them?*
ListMemoryStores, `GET /v1/memory_stores`, accepts `created_at_gte` and `created_at_lte` for the date range and `include_archived` for archived stores.

*5. How does a caller control whether a memory's text comes back?*
A memory is a text document in the store, and its text is the `content` field. List endpoints accept `view` with the value `"basic"` or `"full"`, which determines whether `content` is populated. Fetching a single memory with GetMemory (`retrieve` in the Python and TypeScript SDKs) uses `view="full"` unless told otherwise.